A programming-course site has a help widget, and its developer glues the same standing instructions onto the front of every student question so that Claude acts as a coding assistant.

Those instructions belong in a system prompt. In the Claude API TypeScript SDK it is the top-level `system` parameter of `client.messages.create`, placed beside `messages`. The simple form is a string:

```typescript
const response = await client.messages.create({
  model: "claude-opus-5-6",
  max_tokens: 16000,
  system: "You are a helpful coding assistant.",
  messages: [{ role: "user", content: "How do I read a JSON file?" }],
});
```

The parameter also accepts an array of text blocks. That form lets a block carry `cache_control`, which marks it for prompt caching:

```typescript
system: [
  { type: "text", text: STABLE_SYSTEM, cache_control: { type: "ephemeral" } },
],
```

`STABLE_SYSTEM` stands for the widget's unchanging instruction text.